**`[claude-code:unrecognized_model]` and `claude plugin validate`**

`[claude-code:unrecognized_model]` is a diagnostic line that Claude Code's print mode writes to stderr when a request goes out for a model ID Claude Code doesn't recognize. It was introduced in version 2.1.233, and mapping the ID with `modelOverrides` silences it. In that release the following command also began checking a bare `.claude/skills` directory, reporting SKILL.md files whose frontmatter fails to parse:

```
claude plugin validate
```